**Q: I've used httpx-aiohttp directly for a while, and I remember `aiohttp.ClientConnectionError` turning into `httpx.ConnectTimeout`. The Anthropic Python SDK does the same thing, right?**

Your memory fits upstream httpx-aiohttp 0.2.0, but the Anthropic SDK for Python differs. The SDK keeps its own vendored (copied-in) version of the library, and in that copy's `transport.py`, `aiohttp.ClientConnectionError` maps to `httpx.ConnectError`. Upstream maps the same exception to `httpx.ConnectTimeout`. Anthropic PBC changed this entry of `AIOHTTP_EXC_MAP`, the table of aiohttp-to-httpx exception mappings, so that a connection that fails without timing out is not reported as a timeout. The edit is one of two made to that table in the transport behind the SDK's `DefaultAioHttpClient`.